Between two afternoon appointments, a physiotherapist has about ten minutes free. She finished a lesson called "Knowledge" on Claude Academy yesterday and wants to know whether the next one fits into the gap, and how far along she is.

It fits. In the course "AI Capabilities and Limitations", the lesson after "Knowledge" is "Try It Out: Knowledge", and it takes 5 minutes. It is lesson 7 of 13, so six lessons come before it and six remain once it is done.

She opens "AI Capabilities and Limitations" on Claude Academy and picks "Try It Out: Knowledge" from the Knowledge section of the course outline. The lesson page links back to "Knowledge" as the previous lesson and forward to "Working Memory" as the next lesson, which she can save for her next break.